Nayid Orozco, AI Solutions and Delivery Manager at the humanitarian organization Prosper Global, explained the stakes of CARM, its Community Accountability Reporting Mechanism, in a Claude case study. When a serious report goes unread or is logged as routine, he said, the organization lets down someone who took a risk to speak up and may leave a protection issue unaddressed. In his words, "Speed and correct severity grading are the difference between a mechanism that protects people and one that just collects forms."